**Stopping an MCP server from redirecting the client secret**

A compromised or wrongly configured MCP server might try to steer the OAuth token exchange, which carries the client secret, toward a different server. Claude Desktop prevents this for managed MCP servers by delivering the secret to one place only: the token endpoint of an issuer that the administrator has named, for example `["https://accounts.google.com"]`. For that reason, setting either **Client secret** or **Client secret helper script** makes the **Authorization server** field mandatory.